**A family as the Claude Tag channel default**

A channel default model in Claude Tag, the model new Slack threads in that channel start on, can be a family such as Sonnet in place of a specific version. Set that way, the default keeps tracking the family. Once the organization gets a newer model in it, new threads begin on the newer model, and nobody has to edit the setting. Claude Tag is available on Team and Enterprise plans.